Claude Tag, which appears in Slack as @Claude, had a place in channels belonging to four parts of Anthropic: engineering, GTM, support, and data science. Anthropic said so on the page for its on-demand webinar "How Anthropic works with Claude Tag in Slack". The channels that Claude Tag lives in are among the things that its builders and users show during that session.